**I keep seeing MeetGeek.ai mentioned while browsing the Claude marketplace, and I'm new to all this. What does the product itself actually do?**

According to its Claude marketplace listing, MeetGeek.ai is an AI-powered meeting assistant. The listing says it does three things with meetings held on major conferencing platforms: it records them, transcribes them and analyzes them. The stated result is that conversations become "searchable, actionable knowledge." What you find in the Claude marketplace is the MeetGeek MCP Server, an MCP server for MeetGeek API integration that exposes core features of the MeetGeek.ai assistant, such as full transcripts, summaries and highlights.